**A colleague told me Project Rainier was supposed to roughly double the compute Anthropic had used for training. Is that the right figure?**

No, the stated figure was much larger. On December 3, 2024, Anthropic said that Project Rainier, the cluster of hundreds of thousands of Trainium2 chips it was building with AWS, would deliver more than five times the computing power, measured in exaflops, that was used to train its then-current generation of leading AI models. The claim was forward-looking: it described what the cluster would deliver, and the baseline was the training compute behind Anthropic's leading models as of that date.